An accessibility scan of a ticket-booking page has flagged a problem with one element, and Jonas, a junior developer at a theater, has the page's code open in his editor. He wants the problem corrected right in that file.

The Accessfy Accessibility Checker – WCAG 2.2 plugin in the Claude marketplace has a slash command for this step, `/fix`. It takes an Accessfy finding, which is a problem that Accessfy detected, and fixes it in the file open in the user's editor. To make the correction it relies on the element evidence from the page. Two things therefore matter for Jonas. He needs an Accessfy finding to work from, and the file that he wants changed has to be the one open in his editor when he runs `/fix`.